**Third-party code and suppliers under AI-accelerated offense**

Anthropic's article "Preparing your security program for AI-accelerated offense" tells organizations to prepare for a much higher volume of vulnerability reports. Part of that advice concerns software the organization did not write: what it buys from vendors and the open-source libraries it depends on.

For vendors, Anthropic recommends applying the same expectations an organization applies to itself. The third-party risk management process should put two questions to suppliers: how they are preparing for accelerated exploit timelines, and whether they are scanning their own code.

Anthropic's practical tip for the rising report volume has two parts. Teams should look into open source software and third-party services that evaluate the reachability of vulnerable code. They should also build automated processes that continuously deliver new software updates to IT and production infrastructure, using regression testing on those updates to gain confidence that they can be deployed quickly.

Two further recommendations reduce the amount of outside code in use. The first targets redundancy. According to Anthropic, most large codebases accumulate multiple libraries that do the same job, such as several HTTP clients or several JSON parsers, and this gives attackers more opportunity for no functional gain. Pointing a large language model (LLM) at a lockfile and asking which dependencies overlap, and what migration and consolidation would look like, is described as a one-hour exercise that often pays off.

The second is what Anthropic calls "AI vendoring." OpenSSF Scorecard automatically scores dependencies on signals like branch protection, fuzzing coverage, signed releases and maintainer activity. Some small dependencies will score poorly, perhaps because they are not actively maintained. Anthropic advises against continuing to rely on these and suggests considering having an LLM write its own code to reimplement the functionality actually used.